The `session.thread_*` family of webhook events in Claude Managed Agents gained an extra field on June 9, 2026. The field is `session_thread_id`, and its value identifies the multiagent thread that triggered the event. A receiver can read it to attribute each of these events to the particular thread it came from.